**Worked example: a Windows app whose Zoom meeting UI appears but never joins**

Suppose a developer is building a Windows app with the Zoom Meeting SDK. The meeting interface loads, yet the join fails. She opens the Meeting SDK Windows 5-Minute Preflight Runbook from the partner-built Zoom plugin for Claude and works through it.

She starts with the integration surface, the runbook's first check. Her project does embed the Meeting SDK for Windows, so it passes; a project that used only a REST `join_url` would not match this path. She notices, however, that she began with a custom UI. The runbook advises choosing the default, full UI first and switching to custom only after join/start is stable, so she goes back to the default. Had she been on a wrapper platform (Web, React Native or Electron), extra runtime and bridge checks would also have been required.

Next she compares her code with the runbook's lifecycle order. The SDK is initialized and handlers are registered, then the SDK session/token is authenticated, then the app joins or starts the meeting or webinar with role-appropriate credentials, and finally it handles in-meeting events and network/media state updates. Her code matches.

The fast decision tree covers her exact symptom. A UI that loads but cannot join points to a wrong role, ZAK or password field, or to invalid meeting data. She finds a wrong password field and corrects it.

To confirm the fix she runs the quick probes: init and auth succeed before the join attempt, the flow completes once on her target platform without stale state, and the audio, video and share controls respond to the expected events.